**Q: Running `ant` against Claude Models on Google Cloud (Anthropic managed) from a script. Can I use flags rather than env vars, and a service account rather than my own login?**

Both work. The `ant` CLI accepts its Google Cloud settings as three flags:

- `--google-cloud-project` names the project and defaults to the one your Google credentials carry.
- `--google-cloud-workspace-id` names the workspace, a `wrkspc_...` ID.
- `--google-cloud-location` sets the location and defaults to `global`.

For credentials, `ant` uses whatever Google's Application Default Credentials find. That includes a service account key file named by the `GOOGLE_APPLICATION_CREDENTIALS` environment variable, so a script doesn't depend on a personal `gcloud auth application-default login`. If the service account's credentials carry the project you want, you can leave `--google-cloud-project` out.